A paralegal has just hooked up the team's Slack through an MCP connector and wants the `product-legal` plugin from anthropics/claude-for-legal to notice, without sitting through the setup questions again. The cold-start interview has a flag for that:

```
/product-legal:cold-start-interview --check-integrations
```

This re-runs the availability check for three kinds of integration: the launch tracker, document storage and Slack. It then updates the `## Available integrations` section of `~/.claude/plugins/config/claude-for-legal/product-legal/CLAUDE.md`. It does not re-interview him. The flag is meant for use after connecting or disconnecting an MCP, so the same command serves if he later removes a connector and wants the config to reflect that.